A developer-tools company already has code that parses tiled Merkle logs, and the team wonders whether it can be reused to check Anthropic's access records or whether server-supplied proofs are mandatory.

The checkpoints, tiles and entry bundles of the Access Transparency transparency log (beta) follow the C2SP tlog-tiles wire format exactly. That open specification serves a log as signed checkpoints plus tiles of hashes and entries, so tooling built for it can parse them. Every proof can be computed from the tiles alone.

`GET /inclusion` and `GET /consistency` exist for convenience. Choosing them does not require trusting them: the client takes the hashes that a proof endpoint returns and verifies them against a signed checkpoint. The team can use its own tile code or the proof endpoints.